Few-shot learning is the technique of including concrete examples of input-output pairs in a prompt so that the model understands the task better. The Claude Cookbook guide "Text to SQL with Claude" (September 23, 2024), whose code uses `claude-sonnet-5-5`, applies it as the first improvement to its basic prompt. That basic prompt of instructions, schema and user query already works, and the guide says that adding examples makes it more effective. For Text to SQL, each pair is a natural language question and the SQL that answers it.